**The skill-creator loop**

Anthropic's GitHub repository anthropics/claude-plugins-official includes a plugin called skill-creator. Its skill, also named `skill-creator`, lives at `plugins/skill-creator/skills/skill-creator/SKILL.md`. A skill is a set of instructions for Claude written in a SKILL.md file, and this one helps people build, revise and measure other skills. It is intended for users who want to start a skill from scratch, edit or optimize one they already have, run evals (tests of how a skill performs), benchmark performance with variance analysis, or tune a description so that the skill triggers more accurately.

The method it teaches is iterative. The work begins with deciding what the skill should do and roughly how, followed by a first draft. A few test prompts are then written and run on Claude with access to the skill, and Claude helps the user judge the output both qualitatively and quantitatively. The user's feedback drives a rewrite, and so do any glaring flaws that the quantitative benchmarks expose. This cycle repeats until the result is satisfactory, after which the test set is enlarged and the skill is tried at greater scale.

Two instructions shape the evaluation stage. First, the test runs happen in the background, and Claude is told to use that time to draft quantitative evals if none exist. Where evals already exist, Claude may keep them as they are or modify them, and in either case it explains them to the user. Second, the results are presented through the script `eval-viewer/generate_review.py`, which shows the user the run outputs and lets them examine the quantitative metrics.